On a Friday, a catering company's events manager sits down to summarize her team's week. She has notes on a wedding from three weeks ago and a conference two months away, and she wonders which dates count.

The internal-comms skill in Anthropic's anthropics/skills repository includes a guide to 3P updates ("Progress, Plans, Problems") that sets time windows for gathering content. Progress covers anything between a week ago and today. Problems uses the same window, from a week ago to today. Plans looks forward, covering anything from today to the next week. The guide tells Claude to gather as much context as it can while focusing on the period being written about. By those windows, the old wedding and the distant conference itself fall outside the focus, while this week's events and next week's bookings fall inside.